**`tool_choice: {"type": "auto"}` in the Claude Messages API (beta)**

In the beta version of `POST /v1/messages`, setting `tool_choice` to `{"type": "auto"}` (the `BetaToolChoiceAuto` object) leaves it to the requested model to decide whether to use the tools defined in the request. This variant takes one optional boolean, `disable_parallel_tool_use`, whose default is `false`. Setting it to `true` caps the response at one tool use, so zero tool uses remain possible.

```json
{
  "tool_choice": {"type": "auto", "disable_parallel_tool_use": true}
}
```